Two colleagues at a travel agency disagree about screenshots for their booking agent: Grace wants to send them untouched for maximum detail, while Ben wants them tiny to keep things light. Anthropic's May 2026 computer use guide, which covers the Claude 4.6 family and Opus 4.7, lists both choices among resolutions to avoid. Sending unscaled native-resolution screenshots is, in Anthropic's words, "the most common cause of poor click accuracy," unless the images already happen to fall below the API's resolution limits. Going very low fails differently: below 960x540, too much detail is lost for the model to identify small UI elements accurately. The pair should pick a size between those extremes, such as the guide's 1280x720 default, or 1080p if they use Claude Opus 4.7.